# Troubleshooting: confusing Resources with Tools in an MCP server design

**Symptom.** A design for a Model Context Protocol (MCP) server lists everything that touches files, repositories or APIs under one heading. Reviewers cannot tell which items are context for the language model and which are actions, or who controls each item.

**Cause.** The design merges two separate server primitives, the basic building blocks that an MCP server provides. Specification version 2026-07-28 treats Resources and Tools as distinct and assigns them to different controlling parties.

**How to recognize a Resource.** A Resource is structured data or content that provides additional context to the model. It is application-controlled, which means that it is contextual data attached and managed by the client. The specification's examples of Resources are file contents and git history.

**How to recognize a Tool.** Tools are the model-controlled primitive. The specification illustrates them with API POST requests and file writing.

**Fix.** Go through the list and sort each item.

1. Put the contents of a file under Resources, as data that the client attaches and manages.
2. Put git history under Resources as well, because it is content that gives the model more context.
3. Put file writing under Tools.
4. Put API POST requests under Tools.

**Check.** After sorting, each entry under Resources should describe data or content that the application controls, and each entry under Tools should describe something that the model controls. If "file contents" and "file writing" still share a heading, the design has not yet separated the two primitives.